How similar a piece of machine-generated text is to reference texts can be expressed with a score called Bilingual Evaluation Understudy, abbreviated BLEU. The summarization evaluation in Anthropic's claude-cookbooks GitHub repository includes this metric among its custom Promptfoo evaluations. The script that implements the score for that suite is named `bleu_eval.py`.